**Two attempts on record, and still no answer**

A response can show that a second model was tried and still carry `"stop_reason": "refusal"`. That happens on the Claude Messages API when the requested model declines and the fallback model declines after it; the app is given the last refusal. Code should treat the retry as answered only when `stop_reason` differs from `refusal`. The marker that a retry took place under server-side fallback (beta) is the `fallback_message` entry in `usage.iterations`, and it says nothing about success.